**I'm staring at the `multiagent` parameter in Claude Managed Agents and can't tell how it's laid out. What goes inside if I want only agents I created myself?**

It holds a `type` and two blocks. The type is `"multiagent_20261001"`. The `subagents` block covers agents that the coordinator spawns in threads, and the `workflows` block covers workflow runs, which suit jobs with many pieces. For a team restricted to listed agents, both blocks take the same form: enabled, a `predefined_agents` list, and `inline_agents` disabled. In Python, with `reviewer` as an agent created earlier:

```python
multiagent={
    "type": "multiagent_20261001",
    "subagents": {"type": "enabled", "predefined_agents": [reviewer.id],
                  "inline_agents": {"type": "disabled"}},
    "workflows": {"type": "enabled", "predefined_agents": [reviewer.id],
                  "inline_agents": {"type": "disabled"}},
}
```

Pass this to `client.beta.agents.create(...)` for the coordinator. Managed Agents is in beta, and the SDK sets the `managed-agents-2026-04-01` header for you.